**Q: What quality bar does Anthropic's initiating-coverage skill set for its final report, and why is it so demanding?**

The target in Task 5 (Report Assembly) is professional institutional quality, which the skill describes as "Indistinguishable from JPMorgan/Goldman Sachs." Its reasoning is about the audience: the instructions say the report "will be read by institutional investors making million-dollar decisions." They also describe it as the final work product of a 6-10 hour equity research process. Five qualities are required: complete, comprehensive, professional, thorough and dense. That is the skill's stated goal. The README of the financial-services repository notes that its agents draft work for review by a qualified professional and do not make investment recommendations.